**Q: How many client IDs should I budget for? We're adding Claude login to our website and to our Claude connector, and our secrets inventory needs a count.**

One. For signing in with Claude, a beta feature of Claude Platform, you register your product as a single OAuth app, and that registration gives you a client ID. Your connector in Claude uses that app, and so does your own product, whether it is an app or a website. A second registration for the connector isn't part of the design. The feature is prerelease software, so its endpoints, parameters, and behavior can change during the beta.